For a song-lyric brainstorming tool on Claude Platform, the developer drafts a single workspace with two settings in mind: nothing kept after each request, and whatever Claude stores encrypted with a key from the label's own AWS account. She expects the two to stack neatly.

They conflict within one workspace. The key arrangement is customer-managed encryption keys (CMEK), in which Anthropic encrypts certain data at rest with a key the customer creates in AWS KMS, Google Cloud KMS, or Azure Key Vault. On Claude Platform, a workspace that has a CMEK key must retain data. Because an attached key can't be removed or replaced, she settles the retention question before attaching one. If she attaches the key to this workspace, she accepts that the workspace retains data; if she wants that workspace to keep nothing, it is not the place for the key.